# True or False: Claude API Service Tiers, with Explained Answers

Priority Tier is a Claude API service tier open only to organizations that already hold a capacity commitment. Judge each statement, then read the explanation.

**1. The Messages API lets you send `service_tier="priority"` to demand Priority Tier.**
False. The parameter takes two values, `"auto"` and `"standard_only"`, and `"auto"` applies when nothing is set. The string `"priority"` appears in responses, in `usage.service_tier`.

**2. Service tiers are a legacy feature.**
True. They are marked legacy as a whole.

**3. Standard requests get best-effort availability.**
True. Standard is the default tier, and its requests are prioritized alongside all other requests. Priority Tier requests are placed ahead of the rest, which helps minimize "server overloaded" errors even at peak times.

**4. Once assigned Priority Tier, a request is exempt from rate limits.**
False. It pulls from Priority Tier capacity and from the regular rate limits. The request is declined if servicing it would exceed the rate limits.

**5. An `anthropic-priority-input-tokens-remaining` header proves that Priority Tier served the request.**
False. The `anthropic-priority-*` headers show eligibility, and they can be present even when the request was over the limit. Read `usage.service_tier` for the tier that was assigned.

**6. A 500-token reply from Claude Sonnet 4.6 always uses 500 tokens of Priority Tier output capacity.**
False. Output normally counts 1 token per token, which gives 500. With US-only inference (`inference_geo: "us"`) on Claude 4.6 and later models, including Claude Sonnet 4.6, each output token counts as 1.1, which gives 550.